Products that come with options, handing a filled cart off to your checkout, flows whose steps are ordered, and identity and credentials all come up when you connect a Claude for commerce agent to your own services. They belong to the job of implementing the backend interface, through which the open-source blueprint's agents reach your systems. For a walkthrough of these four subjects, read the backend guide in the blueprint's GitHub repository.